Which client method sends a request that uses the advisor tool? In the Anthropic Go SDK it is `client.Beta.Messages.New`, because the advisor tool sits in the beta namespace. A program built around `client.Messages.New` has to make this call through the beta client path. The struct to look for when declaring the tool is `BetaAdvisorTool20260301Param`.

```go
advisorTool := anthropic.BetaAdvisorTool20260301Param{}
```